A continuous improvement lead has a plausible story for leaking seals: a repair shifted an alignment, the shift wore a tool, and the worn tool scored the surface. He cannot tell which step of the story is weak or what to test on Monday.

The root-cause-capa skill in Anthropic's Claude for Manufacturing plugin structures explanations like this as candidate causal chains. Each link in a chain carries its own evidence for and against, so the repair, the tool wear and the scoring would each show their own support and contradiction. The chains are then ranked by evidential strength, and each names the test that would confirm it or kill it.

This format follows the skill's rule "Rank, do not conclude." The skill holds that a confident wrong root cause is worse than a ranked list, because it closes the investigation and the fix fails.